`BetaToolResultBlockParam` is the `tool_result` content block of the Claude API's beta Messages endpoint (POST `/v1/messages`), which carries the result of a tool call. It requires `type: "tool_result"` and a `tool_use_id` string that matches `^[a-zA-Z0-9_-]+$`. Everything else is optional: `content`, the boolean `is_error`, `status`, `cache_control` and `toolset_name`. A block cannot carry both `status` and `is_error`.

```json
{
  "type": "tool_result",
  "tool_use_id": "call_01",
  "content": "18 degrees and clear"
}
```